**Q: Long-Horizon Coding Agent demo, new fork. How do the workflows know my region, account and runtime?**

A: They are set as GitHub repository variables. The deployment checklist in LEARNINGS.md of anthropics/riv2025-long-horizon-coding-agent-demo, Anthropic's archived AWS re:Invent 2025 demo, lists these four for identifying the deployment:

- `AWS_REGION` is your target region, and all 5 workflows use it.
- `AGENTCORE_AGENT_ID` is your Bedrock AgentCore runtime ID.
- `AWS_ACCOUNT_ID` is your 12-digit AWS account number.
- `APP_CDK_STACK_NAME` is the CDK stack name for the generated app.

The checklist also names variables for approvers and for the screenshot and preview resources, and it points to item B of LEARNINGS.md for the full list of repository variables.